**Telling an override from an inherited limit**

A rate limit on a Claude API workspace is either an override stored for that workspace or, lacking one, the value that the organization has. You will see the second kind in List Workspace Rate Limits only if you pass `include_inherited=true`; otherwise such values are omitted. To tell the two apart, read the `source` object on each limit: its `type` is `organization` for an inherited value and `workspace` for an override.